An empty `content` list after a Bash command does not mean the generated file is gone. With the code execution tool on the Claude API, a file that Claude wrote outside `$OUTPUT_DIR` (the per-command directory whose top-level files get returned) stays in the sandbox container. To get it, make another request against the same container and have Claude copy the file into `$OUTPUT_DIR`, where it will be captured. This works as long as the container hasn't expired. The technique is container reuse: pass the earlier container's `id` in the top-level `container` parameter.